Priya does backend work on a Mac at the office and inside WSL at home. She wants to try a different API timeout with Claude Code this afternoon, and keep it if she likes the result.

On macOS, Linux and WSL the steps are identical. She assigns the environment variable in her shell first and starts Claude Code second:

```bash
export API_TIMEOUT_MS="1200000"
claude
```

The order matters, since the variable has to exist before `claude` launches. Typed this way, the value lasts only for that terminal session.

Once Priya decides to keep it, she copies the `export` line into her shell's startup file so every session picks it up. That file is `~/.bashrc`, `~/.zshrc`, or whichever profile file her shell uses. She makes the edit once on each machine.